**Preparing reference data for scANVI**

Reference preparation is the first step of the scANVI label transfer workflow in the scvi-tools skill of Anthropic's bio-research plugin. It stores raw counts in a `counts` layer of the reference atlas `adata_ref`, taken from `adata_ref.raw.X` if present and otherwise from `adata_ref.X`. It then selects 3000 highly variable genes with scanpy (imported as `sc`), passing the batch key only when a batch column exists, and subsets the data to those genes.

```python
adata_ref.layers["counts"] = adata_ref.raw.X.copy() if adata_ref.raw else adata_ref.X.copy()

sc.pp.highly_variable_genes(
    adata_ref,
    n_top_genes=3000,
    flavor="seurat_v3",
    batch_key="batch" if "batch" in adata_ref.obs else None,
    layer="counts"
)
adata_ref = adata_ref[:, adata_ref.var["highly_variable"]].copy()
```